**`otlpTracesEnabled` (beta)**

`otlpTracesEnabled` was added in beta for third-party (3P) deployments in Claude Desktop v1.22209.0, released on 2026-07-16. It extended what the app exported to the deployment's configured collector, the endpoint that receives its telemetry, so that OpenTelemetry traces were sent as well. The traces came from Cowork tasks and Code sessions.